**Budget memo: what a preserved-thinking replay will cost**

*Purpose.* Our Claude API agent is moving to Claude Fable 5.1, a model with preserved thinking. Its `thinking` blocks stay valid only while the `system` prompt, `tools` and earlier messages come back unchanged. We want to replay captured conversations with `drop_block_probe.py` to see which ones lose reasoning, and we are asking once for the whole measurement budget, before the first run.

*Estimate.* The cost is the number of requests times their input size at current rates. Our slice holds 40 conversations of 12 requests each, or 480 requests, averaging 30,000 input tokens. One `/v1/messages` replay is therefore about 14.4 million input tokens. We will fetch the current rate and will not quote one from memory. Output stays small, because the API reaches its verdict before the first output token and the probe limits `max_tokens` to 16 by default. Every replayed request is still billed.

*Side effects.* Our own tools do not execute, since the capture already contains their results. Server-side tools in a request (web search, code execution, MCP connectors) would run again on the API side if the model called them. The probe blocks that by sending `tool_choice` as `none` wherever tools are declared.

*Controls.*

1. We start with `--yes --count-tokens --mode error`, which uses the free `/v1/messages/count_tokens` endpoint. Its 400s locate breaks, but it returns no `input_transformations`, so dropped blocks can be counted only in the paid run.
2. Nothing leaves the machine unless `--yes` is passed.
3. The first paid run is capped with `--max-conversations` and `--max-requests`.
4. We use a dedicated key in the organization that produced the capture. A replay under another organization's key gets no diagnosis and would reveal nothing about our harness.